Marta designs a team-profile view that shows up inside Claude chats. The outlines around her profile tiles look heavier than she'd like, and she asks her developer what thickness Claude expects so she can put it in the spec.

The view is an MCP App, meaning an interactive interface inside Claude's conversation, and the answer comes from the style variables the host client passes to it automatically. Among those CSS custom properties there is one border width token, `border-width-regular`, and its value is `0.5px`. There is no scale to pick from, so the spec can name that one token. The developer references it together with a border color token:

```css
.card {
  border-color: var(--color-border-primary);
  border-width: var(--border-width-regular);
}
```

Referencing the token helps the tiles feel native to Claude.